The file `forward-proxy-ca.crt` holds the certificate authority (CA) certificate of the forward proxy that Claude Enterprise MCP tunnel images are rebuilt to trust. Its format is PEM. Two things must stay out of it: any private key, and any other CA. Place it in a directory that is empty, then create the Dockerfile for the image build in that same directory.